**All these check-ins seem slow. Why doesn't the lbo-model skill let Claude hand over the finished model and let me review at the end?**

The skill's stated reasoning is that "it's faster to catch a wrong cell reference at the source than to trace it backwards from a broken IRR." For that reason Anthropic's lbo-model skill, in the model-builder plugin of the financial-services repository, tells Claude never to present a completed leveraged buyout model without having checked in at each section.

Its other rules for working with the user point the same way. Errors found during verification are to be fixed before moving to the next section. If the template structure is unclear, Claude is to ask before proceeding. If your requirements conflict with the template, it is to confirm your preference.